One record per customer, identified by a value that reveals nothing you typed in when creating it: that is how the Claude API represents the people and businesses who reach Claude through your product. Anthropic issues the identifier when you create the record, and it carries none of the customer details you supplied. The record is called a user profile, the customer behind it is an end customer, and the opaque identifier is the user profile ID that you attach to each request made for them.